**A known gap between plugin templates and shared files in claude-for-legal**

Several plugin `CLAUDE.md` practice-profile templates in `anthropics/claude-for-legal` point to a directory as though it came with the plugin, yet no plugin directory contains it. The contributor guidance at the repository root treats the mismatch as a known gap, lists it among things to leave alone, and tells contributors not to move the directory silently. That directory, which exists only at the repo root and holds shared templates, is `references/`.